**Changing the `action` of a Claude Tag Bundle Domain**

Three fields have to accompany any change of `action` on a Claude Tag Bundle Domain: `ports`, `methods`, and `path_patterns`. Outside that case, the edit is partial, so a field left out is unchanged, including fields nested in `match`. Editing this allow or block entry does not give it a new identifier. The endpoint in Anthropic's beta Claude Tag API that follows these rules is Update Bundle Domain:

```
POST /v1/organizations/claude_tag/bundles/{bundle_id}/domains/{domain_id}
```